**Our proxy rebuilds every request from an allowlist of known fields and returns a trimmed response. Any trouble with preserved thinking?**

Yes, on both legs. The Claude API checks that history before a replayed `thinking` block is unchanged, so whatever your proxy rewrites counts as an edit, and your users can neither see nor fix it. On the way in, forward the caller's `anthropic-beta` values and `thinking.block_binding` unchanged. On the way out, return `input_transformations`, the body field that reports dropped blocks. Watch your validation as well: an options schema that rejects unknown keys stops a caller from choosing `"drop_block"`, the mode that discards mismatched blocks so the request succeeds. The same rules hold for libraries and gateways.